**Q: My CondSCVI reference model has finished training. How do I get from there to a trained DestVI model on my Visium data?**

Three calls do it in the scvi-tools skill of Anthropic's bio-research plugin. First, register the spatial AnnData object with `setup_anndata`, pointing at the `counts` layer. Next, build DestVI from the trained reference with `from_rna_model`. Finally, train with `max_epochs=500`:

```python
scvi.model.DestVI.setup_anndata(
    adata_spatial,
    layer="counts"
)

spatial_model = scvi.model.DestVI.from_rna_model(
    adata_spatial,
    sc_model
)

spatial_model.train(max_epochs=500)
```

`sc_model` is the CondSCVI (conditional scVI) model trained on the single-cell reference. `adata_spatial` is the spatial data, already subset to the genes it shares with that reference. Once trained, DestVI estimates the cell type proportions at each spot.